**The human in the loop: a definition from AI Fluency for Students**

Lesson 5 of AI Fluency for Students, a course on Claude Academy, is titled "Being the human in the loop." It has two subjects: what the phrase means when a person works with AI, and how that person can develop a personal commitment to using AI responsibly.

The course defines the human in the loop as the decision-maker. This is the person who steers an AI interaction with judgment, creativity and ethics, and who keeps decision-making control in all AI interactions rather than in a selected few.

Three activities make up the role in practice:

1. **Deciding what to ask.** The person chooses the question or request that goes to the AI.
2. **Evaluating the output.** The person checks whether what comes back makes sense.
3. **Bringing values.** The person applies their own values to every interaction.

Consider a student who asks an AI tool for feedback on the structure of an essay. The student chose to ask about structure, which is the first activity. When the AI proposes a new order for the paragraphs, the student weighs whether that order serves the argument, which is the second. Choosing to keep the essay in their own voice is the third.

The lesson pairs this role with a claim about people. It holds that a person's specific talents, experiences and perspectives are uniquely valuable, and that human insight, judgment and care remain irreplaceable.